For the best experience with Anthropic's Customer Support plugin, its README recommends connecting a support platform, a knowledge base and communication tools. A user who has not connected them supplies customer context by hand instead. Anyone who runs into an unfamiliar placeholder, needs to see which tools are connected or wants an alternative tool in a given category is directed to the plugin's `CONNECTORS.md` file.